**Q:** Checking my mental model of the Docker self-hosted sandbox demos in claude-quickstarts: the "environment" isn't really a sandbox template, it's more like a queue my machine pulls jobs from. Right?

**A:** Yes. In the `docker/` and `docker-memory/` demos under `managed-agents/self-hosted-sandboxes/`, a self-hosted Managed Agents environment is a work queue. Your host polls it with the `ant` CLI, authenticating with the environment key:

```
ant beta:worker poll --on-work on-work.sh
```

When the poller claims a session, the `on-work.sh` script starts one short-lived Docker container for it. Each claimed session gets its own container. The two demos share this host side and differ in what runs inside the container.